**A file summarizer that finishes without streaming a word**

Consider a subagent in Claude Managed Agents (beta) that reads a file and hands its summary straight to the coordinator. The client is connected to this subagent's thread stream with `event_deltas[]` set properly, yet not one fragment of text shows up before the report lands. The request needs no repair. Only plain assistant text is previewed, and this worker wrote none: its single output was the report, which is delivered as `agent.thread_message_sent`, an event type that is never previewed.